**The tunnel detail page as a source of deploy values**

The tunnel detail page in the Claude Console shows two values that every MCP tunnel stack deployment needs, with or without programmatic access. One is the tunnel ID, which begins with `tnl_`. The other is the tunnel domain, such as `abcd1234.tunnel.anthropic.com`, which becomes the proxy's `tunnel_domain` and also goes in the server certificate's SAN (Subject Alternative Name). MCP tunnels are a research preview feature of Claude Platform.